**Validating Claude Tag rule sizes before sending a request**

Checking sizes in client code is useful for allow and block rules, because an out-of-range value produces a `400` that has no error code to branch on. A list needs at least 1 item and at most 100, and a path pattern must measure between 1 and 1,024, counted in bytes. A handler written for `domain_limit_exceeded` won't catch these failures, since that code is for a Bundle already holding 500 entries. Both ranges apply to `match` on a domain entry in the beta, Claude Enterprise-only Claude Tag API.